Kwame manages an account that bought his company's payroll product a year ago. His quota now depends on growing existing customers, and he wonders what more this client could use and whom he should talk to about it.

In the Humantic AI plugin for Claude, the `expansion-play` skill is built for sellers and account managers working on an upsell. It identifies what else a current customer ought to be buying, which person to bring it up with, and when to do so. One step comes ahead of all that: the skill first checks that the current deployment is demonstrably working. For Kwame, that means the question of whether the payroll product is visibly succeeding at the client is examined first, and the suggestions about additional purchases, the right contact and the timing follow that check.